Sending a Claude Enterprise sign-out over plain HTTP means supplying the beta header yourself, whereas the SDK and the `ant` CLI send it for you. Leave out `anthropic-beta: admin-user-sign-out-2026-10-08` and the Admin API's beta endpoint `POST /v1/organizations/users/{user_id}/sign_out` replies with 400 and a message naming that value. A path ID lacking the `user_` prefix also draws a 400. An ID such as `user_01AbCdEfGhIjKlMnOpQrSt` has the right prefix, but if it matches nobody in your organization, the status is 404.